**Where's the page for linking GitHub to Claude Tag? And does Claude Code need a second connection?**

The page is **Organization settings > Git providers**, at `claude.ai/admin-settings/source-control`. It is shared with Claude Code, and one connection serves both products, so you don't link twice. There is also a route from Claude Tag admin settings, available until the Claude GitHub App (Claude's own GitHub identity) is installed: on the **Claude's connectors** tab under **Claude's access**, click **Add** and select **GitHub**. Whoever completes the link must be both an owner of the GitHub organization and an Owner in the Claude organization.